While mocking responses for unit tests, the author of a warehouse shift-report summarizer needs to know what one cap on a Claude workspace looks like, and whether the mock should vary where each number came from. The real data comes from the Rate Limits API at `/v1/organizations/workspaces/{workspace_id}/rate_limits`, an Admin API endpoint. Its default response holds overrides only, so every item in `limits[]` has four fields and a fixed origin:

```json
{
  "type": "input_tokens_per_minute",
  "value": 500000,
  "org_limit": 10000000,
  "source": { "type": "workspace" }
}
```

`type` names the limiter, `value` is the override, `org_limit` is the organization's figure (or `null` if it has none), and `source` says where `value` comes from. For the default call, `source` is always `{"type": "workspace"}`. A fixture containing `{"type": "organization"}` belongs only to tests of requests that pass `include_inherited=true`.